Before approving a dependency upgrade, Bashir collects his team's wishes: use Claude on Vertex in Europe, stop hard-coding request headers, raise or lower a file size ceiling, and stop digging the workspace identifier out of responses by hand. He needs the oldest Anthropic TypeScript SDK version that satisfies everyone.

Each item maps to a release:

- 0.88.0 (2026-04-10) added a Vertex EU region.
- 0.90.0 (2026-04-16) added token budgets and `user_profiles`.
- 0.92.0 (2026-04-30) added support for setting headers via env.
- 0.99.0 (2026-05-27) added support for custom file size caps.
- 0.118.0 (2026-08-18) added client helpers for accessing the workspace ID in response headers.

The workspace ID helpers are the latest of these additions, so version 0.118.0 of the TypeScript SDK is the minimum that covers his whole list.